**We tag everything. Am I right that metadata on an Anthropic vault credential tops out at 16 pairs?**

That's correct. On the `anthropic_beta_vault_credential` resource of the Anthropic Terraform provider, `metadata` is an optional map of strings for arbitrary key-value data, limited to 16 pairs. A key may run to 64 characters and a value to 512. For a label that people will read, there is also the optional `display_name`, a human-readable name of up to 255 characters. For example:

```terraform
display_name = "Example credential"
metadata     = { environment = "production" }
```